**Query for who used the Compliance API**

*Need a report of which credential pulled compliance data. Filter?*

Scope the Claude Compliance API Activity Feed to the `compliance_api_accessed` type:

```bash
curl --fail-with-body -sS -G \
  "https://api.anthropic.com/v1/compliance/activities" \
  -H "x-api-key: $ANTHROPIC_COMPLIANCE_ACCESS_KEY" \
  -H "anthropic-version: 2026-10-21" \
  --data-urlencode "activity_types[]=compliance_api_accessed"
```

Do the attribution in your client. For each activity whose `actor.type` is `api_actor`, read `actor.api_key_id`. That value points to the specific Compliance Access Key or Admin API key behind the access.

Label the report as incomplete by nature. Most Compliance API calls emit these activities, but some leave none, including calls that succeed. A stretch without records therefore doesn't show that nobody queried compliance data.